Fallback logic is required in any handler that branches on Claude API error codes, for two reasons: only some errors include a code, and new codes can be added over time. In either situation, use the HTTP status or the error's `type`. When a code is present, it appears at `error.details.error_code` and pinpoints one of the causes that share a `type`. The full list is under `ErrorDetails` in the API reference.

```python
# error is the parsed "error" object; known_codes is your own set
code = error.get("details", {}).get("error_code")
key = code if code in known_codes else error["type"]
```